**What is the Lumonic plugin in the Claude marketplace, and does adding it let Claude see everything in our Lumonic account?**

No, Claude does not get blanket access. Lumonic is a plugin listed in the Claude marketplace that connects Claude to portfolio monitoring and reporting data, so that you can analyze portfolio data and reporting inside Claude. The listing describes that data as permission-aware, and it states the limit directly: Claude can only access the Lumonic workspaces and data available to the authenticated user. If you sign in and your Lumonic account can reach two workspaces, those two are what Claude can reach through the plugin. A workspace outside your own access stays outside Claude's access as well.